The aia-generation skill in the ai-governance-legal plugin of Anthropic's claude-for-legal repository writes AI impact assessments, and it rejects "Bias" as a risk entry on the grounds that it is "Too vague." As an illustration of an acceptable entry, it offers: "Résumé scoring model trained on historical hires; if historical cohort was demographically homogeneous, underrepresented candidates may be systematically scored lower". The example is hypothetical and shows a risk tied to the system's design.